**If I pass several filters to the artifact analytics endpoint, are they ANDed or ORed?**

It depends on whether they share a dimension. On Get Artifact Activity, the Claude API's beta endpoint at `GET /v1/organizations/analytics/artifacts`, each `filter[]` value is written as `dimension:value`, for example `filter[]=rbac_group_id:{id}`. Repeating the parameter with the same dimension combines the values with OR. Filters on different dimensions combine with AND. A request can hold at most 100 `filter[]` entries.

```bash
curl -G https://api.anthropic.com/v1/organizations/analytics/artifacts \
    -H "Authorization: Bearer $ANTHROPIC_API_KEY" \
    -d 'date=2026-09-01' \
    -d 'filter[]=product:chat' \
    -d 'filter[]=product:cowork' \
    -d 'filter[]=is_shared:true'
```

This request asks for artifacts whose product is `chat` or `cowork` and which are also shared.